**Is there something in the Claude marketplace that can help me put together a marketing campaign? I use Mailchimp already.**

Yes. The Claude marketplace lists a plugin called Intuit Mailchimp, and its stated purpose is short: "Create marketing campaigns." A plugin here is an add-on that is offered through the marketplace, and the Intuit Mailchimp page has an "Add to Claude" button. The listing describes a flow that starts from business goals that you provide and ends with campaign assets imported into a Mailchimp account. Since you already use Mailchimp, you would connect your existing account when you are ready to send.